Customers of a knitting-pattern generator download a finished chart once the agent is done. The developer's workaround is a race: copy the chart out of the container before the container disappears.

A mounted folder removes the race. The example spawn script for self-hosted Claude Managed Agents (beta) creates a host directory named after the session, then mounts it as the sandbox's workspace:

```bash
mkdir -p "/host/outputs/$ANTHROPIC_SESSION_ID"
```

The `docker run --rm` command then includes this option:

```bash
-v "/host/outputs/$ANTHROPIC_SESSION_ID":/workspace
```

After the sandbox exits, the session's deliverables are still in that directory. The `/host/outputs` path is only an example, and any host directory works. The folder holds more than the chart, because the mount also collects intermediate files and the downloaded `skills/` tree, so the download step should pick out the file it wants.